`anthropic.message.batch.id` and `anthropic.message.batch.request.custom_id` are string attributes that the Claude API adds to the `anthropic.messages.create` OpenTelemetry span when it processes a request in a Message Batch. The first is the ID of the batch that the request is in. The second is the request's `custom_id`, the same value that labels the request's entry in the batch's results.